**Q: Whose account should a Claude for Manufacturing connector log in with?**

A dedicated integration user, meaning an account that exists for the connector and belongs to no individual. The custom-connector skill in Anthropic's Claude for Manufacturing plugin says never to use someone's personal login, and it gives two reasons. First, access tied to a person breaks the day that person changes roles or leaves, usually at the worst possible moment. Second, the access can't be revoked without locking that person out of everything else they use the same login for.